Bidders on an antiques auction site ask a Claude API agent to research a lot before it closes. To keep the conversation tidy, the developer overwrites a timer line in the first user message on every turn. The cache stops matching soon after.

The overwrite is the cause. Prompt caching depends on the start of the request, the prefix, matching what was sent before, and rewriting earlier content breaks that match.

An elapsed-time clock should be appended after the newest user message and never updated in place. It shows the time used against any limit, in wording such as "40 seconds used of 90". The preferred form is a new message, a mid-conversation system message where the model accepts one. Otherwise the clock goes at the end of the newest user message, and older clocks stay in the history as sent.